No choice of model takes live text previews in Claude Managed Agents out of beta. Whether the session runs on `claude-opus-5-6`, `claude-sonnet-5-6`, `claude-haiku-5-5`, or another supported model, event deltas carry beta status. Like other features that are not yet part of the standard API, they are reached through a beta header on the request. The value that event deltas require is `managed-agents-2026-04-01`.